Two teammates at a publishing startup split the work of testing Claude models. Sofia sent her model's requests through the Batch API, which processes requests asynchronously at half the price on input and output tokens. Kwame ran his at standard rates. They pasted both bills into one sheet, and Sofia's model now looks cheaper than it should relative to Kwame's.

The sheet mixes two price bases, so part of the difference comes from the discount and not from the models. When comparing Claude models by cost, batch rates and standard rates must not appear in the same comparison. The pair should choose one basis and work out every model's cost at batch rates, or every model's cost at standard rates. With all rows on the same basis, they can compare cost per completed task: each run's total cost divided by the tasks that model completed.